**Q: Our MDM profile sets a few environment variables for Claude Code, and the claude.ai console sets others. Does one `env` block wipe out the other?**

No, provided you run Claude Code v2.1.223 or later. The managed `env` block merges variable by variable across the admin-controlled sources. An entry from endpoint-managed settings (MDM, registry or a managed settings file) applies in two cases: when the server-managed configuration from the claude.ai console leaves that variable unset, and while a cached server value for it is being withheld until the server confirms the settings.

Two groups don't merge per key. The telemetry variables move together as a unit, and routing variables paired with a credential key such as `apiKeyHelper` apply only when their source is the selected one.